**`InputJsonEvent` for streaming tools**

`Anthropic::Streaming::InputJsonEvent` delivers tool input while it streams in the Anthropic Ruby SDK. Pass `tools:` to `client.messages.stream` and match the event: `partial_json` is the incremental JSON, and `snapshot` is the full JSON so far. For parsed tool calls, grep the accumulated message's content for `Anthropic::ToolUseBlock`. `GetWeather` is an `Anthropic::BaseTool` subclass.

```ruby
stream = client.messages.stream(
  model: "claude-sonnet-5-6",
  max_tokens: 1024,
  tools: [GetWeather.new],
  messages: [...]
)

stream.each do |event|
  case event
  in Anthropic::Streaming::InputJsonEvent
    puts(event.partial_json) # Incremental JSON
    puts(event.snapshot)     # Full JSON so far
  else
  end
end

tool_uses = stream.accumulated_message.content.grep(Anthropic::ToolUseBlock)
```